`availableModels`, the administrator-set model allowlist in Claude Code, applies to the main session model through each of these routes: the `/model` command, the `--model` flag, the `ANTHROPIC_MODEL` environment variable, the `model` setting, `ANTHROPIC_DEFAULT_MODEL`, and the model restored when a session is resumed. It governs alias resolution too. `ANTHROPIC_DEFAULT_OPUS_MODEL`, `ANTHROPIC_DEFAULT_SONNET_MODEL`, `ANTHROPIC_DEFAULT_HAIKU_MODEL`, and `ANTHROPIC_DEFAULT_FABLE_MODEL` cannot redirect an allowed alias to a model that isn't on the list.